Claude Opus 4.6 was the fastest model integration that Descript, the video editing company, had done up to that point. It took half a day to get from the model's release to an understanding of its strengths and weaknesses. When the case study on Descript was written, the team was focused on multi-turn success metrics, which look beyond single-query evaluations to how well the Underlord agent performs across entire collaborative editing sessions.